A QA tester is handed a build of an app meant to run inside Zoom and asked whether it is basically healthy before the team books a longer test session. She needs a few fast pass-or-fail signs.

The Zoom Apps SDK preflight runbook, from the partner-built Zoom plugin in the anthropics/knowledge-work-plugins repository, lists three quick probes. The app loads inside the Zoom client without a blank panel. SDK init succeeds and returns the expected capabilities. The OAuth flow completes, and API calls work with the granted scopes.

She can run them in that order: open the app in the Zoom client, check what SDK initialization returns, then authorize and make an API call. A failure points to a known area in the runbook: a blank panel to the domain allowlist, HTTPS or CSP headers, an unavailable API to context or capabilities, and OAuth trouble to redirect, state or scope mismatches.